**Getting a fresh JSON schema when a model class changes**

When a Python model class changes its JSON schema at runtime, the way to pick up the current version on every call is to pass `Model.model_json_schema()` in place of the class:

```python
schema = transform_schema(Model.model_json_schema())
```

This matters from Anthropic Python SDK 2.16.0, released on 2026-12-01. As a structured outputs performance improvement, that version extended the first-schema-wins behavior of `parse()` and `stream()` to `transform_schema()`.